The leadership of an engineering consultancy wants to see how Claude works for one team before everyone gets it. Henrik, who manages Claude Enterprise there, has considered switching everything on and asking the other staff not to touch it yet.

"Pilot, then widen" does this properly. It is the approach for a rollout objective that calls for testing Claude with one team before giving members access. The admin grants the surfaces (the places where members use Claude, such as Claude chat or Claude Cowork) to the pilot group alone and widens from there.

Henrik turns the surfaces on organization-wide and attaches them only to the proposal team's Custom role. What he learns from that pilot shapes the broad rollout, and other groups wait until the objective says to widen. He also checks who holds built-in roles, because those members get every surface that is on.